YMCA South Australia cut the time needed for operational reports by using Claude, according to the Claude case study on the nonprofit. Reports that previously took a full day to compile can now be produced in less than 30 minutes. They include cross-site benchmarking, trend analysis and recommended actions. The change frees site managers to spend that time on programs and community relationships.